**Q: Can different teams get different MCP servers in the Claude Office add-ins, or is it one list for the whole company? And where does that list go?**

Both are possible. For the Claude add-ins in Excel, PowerPoint, Word, and Outlook on a third-party platform (Amazon Bedrock, Vertex AI, Microsoft Foundry, or an LLM gateway), the list is the `mcp_servers` configuration key, a JSON array with one entry for each remote MCP server. Set it in the add-in manifest and everyone gets the same list. Return it from a bootstrap endpoint and the list can vary by user. When you put it in the manifest URL, URL-encode the JSON and place it after the `#` character.